**What does "On for some roles" next to Project coordinator mean?**

It means at least one custom role in your Claude Enterprise organization lacks a permission that Projects require. Projects are the Claude Code public beta feature where Claude coordinates tasks as threads, and **Project coordinator** is the organization setting for them at **Organization settings > Projects**.

A member on a custom role needs six permissions: **Chat**, **Code execution and file creation**, **Chat and Cowork unified**, **Projects**, **Claude Code**, and **Claude Code cloud sessions**. The **On for some roles** caption appears beside the toggle when a role is missing any of them. Select **Edit role access**, also beside the toggle, to add the missing permissions.